Every quarter Priya teaches a library class on spotting scams. This time a student asks whether letting an AI assistant log in to websites makes password theft easier or harder.

Anthropic's answer for Claude Duet, its agent that acts across a user's accounts, is that an agent which signs in for someone changes phishing in two ways.

The first works in the user's favor. Claude Duet's sign-in form, where a user types a password inside the Claude app, is designed to keep that password from the model. A hidden instruction therefore has a harder time extracting it.

The second is a risk. The form is itself a target, because, in Anthropic's words, "anything that asks for a password can be imitated." For that reason the real form appears only inside the app, during a sign-in the user asked for.